A landscaping firm's manager wants weekly overviews on screen, but proposals have to go out as documents that clients receive and staff revise. One fixed format suits neither need fully.

Anthropic's small-business plugin stores an `Output preference` line in the business profile, and three of its values bear on this. With `docx`, a skill delivers a DOCX document instead of the artifact page and says the preference is the reason. With `md`, it delivers a markdown file instead of the page and likewise says why.

The manager's case fits `best for skill`, which lets the skill decide for each deliverable. A dashboard or screen renders as an artifact, the plugin's HTML page. Anything that gets submitted, printed or edited elsewhere, such as a proposal, an application narrative or a redline, ships in the document format that the skill already names.